Input token charges climbed for a wedding-planning chat service after it moved from Claude Haiku 4.5 to Claude Sonnet 4.6 on the Claude API. Couples hold long, many-turn conversations, and the token counts on later turns grew more than the visible messages explain.

One default that differs between the models is worth checking. A thinking block holds Claude's reasoning for a turn. Claude Haiku 4.5 strips thinking blocks from earlier turns. Claude 4.6 and later models, Claude Sonnet 4.6 included, keep earlier thinking blocks in the context and bill them as input.

This is tied to the change of model, so it matters whenever a move from extended thinking (`budget_tokens`) to adaptive thinking (`thinking.type` set to `"adaptive"`) also switches models. For its cost and context estimates on Claude Sonnet 4.6, the team should count past thinking blocks as part of each request's input.